An administrator maintains dozens of shared skills and custom commands for Claude Code. A startup notice in his interactive session says that some names were refused, and opening every file to hunt for invisible characters would take a long time.

Claude Code refuses names that contain characters such as zero-width spaces or icon-font glyphs, and its debug log records which name it refused. He starts Claude Code from his shell with the debug flag:

```bash
claude --debug
```

Searching the debug log for `[names]` then shows the refused name. The startup notice that tipped him off appears in interactive sessions.

Once he has renamed the folder or file, or edited the `name:` line in the frontmatter, he restarts the session. The restart is unnecessary only when the file sits in a directory that Claude Code watches for changes.